**How far can a pass-rate drift by chance?**

About ±14 points is the uncertainty on a pass-rate measured from 25 cases with 2 repetitions each. To estimate it for another Claude app eval, multiply cases by repetitions, take the square root and invert. A set of 80 cases repeated 5 times gives 400 runs and around ±5 points; so would 100 cases repeated 4 times, since the product is the same. Written out, the estimate is `1/sqrt(n·reps)` for `n` cases and `reps` repetitions, and it is known as the noise floor.